Managed Agents does not offer programmatic tool calling. Programmatic tool calling is the Claude Platform feature in which Claude writes code inside a code execution container and that code calls your tools, filtering results before they reach the context window. Its status for Managed Agents is "Not available". The API that does provide it is the Messages API, on select models, with the code execution tool at version `code_execution_20260120` or later.